Keeping tools-list changes on one notification stream and resource updates on another is permitted for a Model Context Protocol (MCP) client under specification version 2026-07-28, since several subscriptions MAY be active at the same time. To separate the incoming notifications, the client reads the `io.modelcontextprotocol/subscriptionId` value that each one carries and matches it to a JSON-RPC request ID. That ID belongs to the request that opened the subscription, which is a separate `subscriptions/listen` call for each one.